Two or three people held the knowledge of which data warehouse tables to query and how to read them, building a dashboard took weeks, and alerts reported raw metrics without any context. That is Anthropic's account of its finance and strategy team before Claude Cowork. The team began changing this with a connection: it linked Claude Cowork to the warehouse through MCP (Model Context Protocol) and then put ad-hoc questions to the live data.